**Q: I'm new to this. If I run the MCP Inspector Docker image with no arguments, what does it actually start? I assumed it runs as root like a lot of containers.**

It doesn't run as root. The `ghcr.io/modelcontextprotocol/inspector` image runs as the non-root `node` user, uid `1000`, and that user cannot modify the installed Inspector package.

With no arguments, the image starts in `--web` mode, which is the browser interface. Inside the container it binds to `0.0.0.0:6274`. Browser auto-open is off, so you open the page yourself after publishing the port:

```bash
docker run --rm -p 127.0.0.1:6274:6274 ghcr.io/modelcontextprotocol/inspector
```

That `0.0.0.0` bind refers to the container's own interfaces. On the host, the `127.0.0.1:` prefix limits the published port to loopback, and it should stay on every port you publish.